**Q: Am I right that the Find Your Great connector goes beyond activity lookups and has tools for things like scores, teams and plans?**

Yes. Besides activity tools such as `list_activities`, the Find Your Great connector on the Claude marketplace includes tools named for evaluations, scores, members, teams, goals, plans and company research:

```
get_evaluation_detail
get_score_history
get_member_scores
get_member_detail
get_member_impact_chain
get_team_detail
get_team_goal_detail
get_plan_detail
get_great_detail
get_value_barrier_detail
get_company_research
```

According to the listing, all 44 of the connector's tools are read-only. The listing also says that every tool is scoped to the account that authorized the connection, so it can never read another member's data, and that statement covers the `get_member_` tools as well.